# Code review: resetting labels and skills on a Bedrock agent

The change under review sends this body to the beta Update Agent endpoint for Claude Managed Agents on Amazon Bedrock. Its stated goal is to wipe the agent's metadata, which holds the keys `team` and `stage`, and to remove its skills.

```json
{
  "name": "My First Agent",
  "metadata": null,
  "skills": []
}
```

**`"metadata": null` does not do what the author intends.** A null for the whole field never clears the metadata. The service either ignores it or fails the request with a 400 error and saves nothing, which would also lose the skills change. The `metadata` field carries changes, key by key: a string value adds or replaces a key, a null value deletes that key, and omitting the field keeps everything. Clearing it all therefore means naming each key with null. For later additions, note that stored metadata holds at most 16 keys of up to 64 characters each, with values of up to 512 characters.

**`"skills": []` is correct.** The `skills` field lists folders of skills, which appear in a response in a form such as `{"path": "/workspace/skills", "type": "sandbox_path"}`. Unlike metadata, it is a full replacement, limited to 20 entries, and either an empty array or null clears it.

**`name` is unnecessary.** Every body parameter is optional, and an omitted configuration field retains its existing value. Resending the unchanged name adds nothing.

Suggested revision:

```json
{
  "metadata": {"team": null, "stage": null},
  "skills": []
}
```